**As an Enterprise admin, can I pull a local Cowork conversation by API and then delete it?**

Pull it, yes; delete it, not yet. A local Cowork session runs on the user's computer, and Cowork stores its conversation history there. In Claude Enterprise organizations where Chat and Cowork are separate options, admins can retrieve that conversation content through the Compliance API. Deletion endpoints for local sessions aren't available yet, however, and admins can't centrally manage or delete the history held on users' machines. Don't count on standard retention to remove it either, since locally stored Cowork history isn't subject to Anthropic's standard data retention policies.